Henrik tracks tooling costs for a research software group. He had configured Claude to review pull requests sparingly, yet reviews are now showing up after many pushes. The developers say that the approval rules they added last week are only a trial.

Those rules are the Claude Approvals starter policy "Let Claude approve when Code Review passes". Claude Approvals is a check on GitHub pull requests that reports who still has to approve, and this policy can start a billed Code Review at each push.

The trial status doesn't make it free. Observe mode, where the check shows what the policy would decide and normally counts as passing, is billed too. Henrik's earlier configuration doesn't cap it either: if the Code Review settings ask for fewer reviews, the policy adds to them. The model runs that a policy starts are paid with the Claude organization's usage credits.